The Compliance API has to be enabled ahead of time if an Enterprise Admin API key is going to hold its scopes. That key type is what a program uses to manage or report on a Claude Enterprise organization. A parallel rule covers the `read:analytics` scope: obtain access to the Claude Enterprise Analytics API first, and create the key afterward. A key that needs both kinds of scope has both prerequisites.